**Our provisioning script needs to add a connector permission to one of our Claude Enterprise custom roles. Which POST endpoint does that?**

None does. In a Claude Enterprise (claude.ai) organization, the Admin API treats custom roles as read-only. Its role endpoints give you a catalog: the custom roles that belong to your organization, and the permissions that each one grants. They don't change anything.

Roles come from one of two places. Either they were defined in claude.ai organization settings (https://claude.ai/admin-settings), or Anthropic provisioned them. Custom roles are managed in those organization settings, so that is where a permission change belongs. Your script can still read the roles afterward to check the result. These endpoints exist only for Claude Enterprise, and Claude Console organizations can't call them.